Klaviyo said in Anthropic's article "Building commerce agents with Claude" that every brand on its platform "sits on more customer data and decisions than any team could act on by hand." In Klaviyo's account, Claude closes that gap. It takes consumer preferences and performance data and turns them into the insights, campaigns and personalization that drive revenue, which Klaviyo gave as its reason for continuing to build with Anthropic.